Wei, an operations lead, has two chores this week. One is to turn a long planning thread in his team's Slack channel into a document that everyone can follow. The other is to reorganize a folder of his own working files. He isn't sure whether one Claude product should do both.

The dividing line is who the work belongs to and where it happens. Team work in shared Slack channels is a job for Claude Tag, available on Team and Enterprise plans: Wei mentions `@Claude` in the planning thread, and the exchange stays visible to the channel. Personal work on his own files is a job for Cowork or Claude Code. Claude Tag runs tasks in a temporary sandbox rather than on his computer, so he takes the folder cleanup to one of those two products.